**Q: Users want our custom Claude skill to cover another industry. Should I upload a second skill under a new name?**

You can extend the existing skill instead. The Claude Cookbook notebook "Building custom Skills for Claude" (October 15, 2025) uses two steps: first edit the skill's files, then create a new version of the same skill.

Its example expands the Financial Analyzer, a custom skill that calculates and interprets financial ratios. Step one opens `interpret_ratios.py` in the `analyzing-financial-statements` folder and adds healthcare industry benchmarks, with thresholds for current ratio, debt-to-equity, ROE, gross margin and P/E ratio. Step two creates the new version containing that enhancement. Because custom skills are versioned, the history is maintained and rollback is possible.